**Q: I've used Claude Code for a while. What should I add to my plans so Claude can tell whether it got the result right?**

Add success criteria, and state them explicitly while the plan is being written. Claude needs a clear picture of what "correct" looks like before it can be confident in its results. In Claude Code's Explore, Plan, Code, and Commit workflow, the plan is what Claude uses to measure success, so that is where the definition belongs. If you're adding WebP conversion to an image upload pipeline, for instance, write into the plan what a correct conversion result is. Doing this makes the coding phase go more smoothly.